The Agent tool in Claude Code gained an `effort` parameter in version 2.1.292, so Claude runs a sub-agent at the effort level the user asks for. That release also set a maximum of 256 characters for agent names. A longer agent name is rejected, while a `name` longer than that in a skill or a plugin file is ignored.